The platform team at an esports league needs its match-statistics assistant's connection to initialize again, as a fix directs, but every change reaches the cluster through Argo CD and nobody runs commands there by hand.

A Claude Enterprise MCP tunnel deployed with Argo CD reruns setup through one value and a sync:

1. Set `setup.skip: false`.
2. Start a full sync. If a sync has already failed, start it the way the fix titled "An Argo CD sync fails at setup" describes.
3. If the install uses your own certificate authority (CA), set `setup.skip` back to `true` afterward.

The league brought its own CA, so the third step applies and is worth adding to the team's checklist. The `mcp-tunnel` Secret must be kept during the process: it can hold a CA already on the tunnel, and setup keeps that CA.